**Questions operators ask before deleting MCP tunnel credentials in Claude Enterprise**

These answers cover cleanup after an MCP tunnel install's wrong domain or ID has been corrected and deployed. The "wrong tunnel" is another tunnel whose ID or tokens the install or an added host used, for which setup ran, or which lists the install's certificate authority (CA). On a research preview tunnel (a **Beta** badge, **Beta token**, or no **Connect tokens** section on its page), the steps apply only on release 3.0.0 or later.

*How quickly does revoking a CA take effect?*
Immediately. Every install that still uses the CA starts failing requests, and the failures last until an Owner adds the CA again or it is replaced.

*On which tunnel may a CA be revoked during this cleanup?*
Only on the wrong tunnel. Even there, any token or CA that one of that tunnel's installs still uses stays in place.

*How do I learn whether another install shares my CA?*
Print the CA fingerprint of the corrected install, then print the fingerprint of each install on the wrong tunnel, using each install's own name. A match with another install there means that the CA is kept on the wrong tunnel.

*Can a stopped install be left out of the comparison?*
No. Stopped installs are compared too.

*Which Kubernetes Secret goes away after a connect token change on Helm?*
The old connect token Secret, whose name was recorded from `tunnel.connectTokenSecret` before the new token was stored. This deletion applies only if a new connect token was stored.

*Should the `mcp-tunnel` Secret be deleted with it?*
No, it is kept. An install with another install name uses that name in place of `mcp-tunnel`.